**Q: I already did the setup step when I deployed another webhook provider from claude-quickstarts. I need to redo it for the Cloudflare Worker demo, right?**

No. The five webhook-started providers in the self-hosted sandbox demos of anthropics/claude-quickstarts share one directory, `managed-agents/self-hosted-sandboxes/webhook-demo/`, so the setup is run once whichever of them you deploy. The step itself, run from that directory, is:

```sh
ant apply .
```

`ant apply` reads the agent from `agents/webhook-demo.md` and the self-hosted environment from `environments/webhook-demo.yaml`. It shows you the plan, creates both resources once you approve, and records their IDs in `claude-lock.json`. The Cloudflare Worker demo then takes its agent and environment IDs from that lockfile.